Claude Security received a new beta version that Anthropic announced in its Claude changelog on October 21, 2026. The entry's headline reads "Claude Security keeps scanning as your code changes." Anthropic summarized the release in three points: Claude Security follows a team's repositories, it tracks findings until they are fixed, and it connects to the team's tools by API and by MCP.